Early in the day, a game developer wants Claude to check with him before touching his save-file code. By afternoon he's doing routine cleanup and wants fewer interruptions. He can't find where to adjust this, and his screen looks different from a teammate's.

Permission modes in the **Code** tab of Claude Desktop (Claude Code) decide whether Claude asks before editing files, running commands, or both. He can change the mode during a session from whichever of two controls his app displays:

* the mode selector in the row under the prompt box
* the **Permission mode** option in the prompt box's **+** menu

Manual fits his morning work, because he approves changes himself. If his studio is on Enterprise and a mode is absent, an admin may be the reason: Enterprise admins can restrict which permission modes are available.